**Which limit usually governs Claude's image resize**

The visual token limit, a cap on how many 28×28 pixel patches an image may cost, sets the final size for nearly all photos and screenshots sent to the Claude API. The edge limit, a cap on side length, decides the outcome only for elongated images like panoramas or tall phone screenshots. On a standard-tier model, a 1920×1080 screenshot becomes 1456×819. Scaling by hand to the 1,568 px edge would predict 1568×882 and leave every coordinate noticeably off target.